**Q: I delete old sessions from the Code tab in Claude Desktop to tidy the list, since I can always bring one back in the terminal with `claude --resume`. That still works, doesn't it?**

Not anymore. Claude Desktop v2.9939.2 (2026-09-24) changed session deletion in the Code tab to also remove the session's Claude Code transcript and related files from your computer. With those files gone, this Claude Code CLI command can no longer reopen the deleted session:

```
claude --resume
```

On v2.9939.2 or later, delete a Code tab session only when you don't expect to resume it, either in the app or from the command line.